`dontAsk` mode in Claude Code is intended for CI pipelines and restricted environments, where you define in advance what Claude may do. Tool calls that would otherwise prompt are denied automatically, though an installed mod can still approve some of them. Start a session in the mode with the `--permission-mode` flag:

```bash
claude --permission-mode dontAsk
```

While the mode is active, the status bar reads `⏵⏵ don't ask on`.